Tool changes made as part of a migration to Claude Sonnet 5.6 belong in new conversations. The Messages API verifies that the tools, system prompt, and messages before a returned thinking block are the same as they were. Altering the tools in a conversation that's already underway fails this verification, and Claude Sonnet 5.6 answers with a "bound to a different conversation" 400 error by default. Replacing the `computer_20251124` tool with the `computer_toolset_20260801` toolset is one example of a fix that changes tools.